**Feature rollout progression in Claude Enterprise**

The feature rollout progression that Anthropic suggests for Claude Enterprise introduces advanced capabilities gradually, in four stages:

1. Core features: Projects, Artifacts, Connectors
2. Intelligence features: Enterprise Search, Research
3. Integrations: Claude Code, Skills
4. Automation: scheduled tasks, custom connectors

The gradual pace lets teams build confidence without feeling overwhelmed. This order is offered as one natural progression that an organization might follow during the Scaling Adoption phase.